**Q: Checking my understanding of commerce-agents: if a product lists "king" as a size and "blush" as a color, but I never send a king/blush variant, the shopping agent treats that combination as not sold. Right?**

A: Yes. In the backend model of Anthropic's commerce-agents repository, only the variants listed under a family exist. A family is a product with options, and a variant is one specific combination of option values with its own id, price and stock. When the king/blush row is absent, the product is not sold in king/blush, even though both values appear among the options. The agent tells the customer so and offers the nearest listed variant. A combination you do sell but have run out of is a separate case: it keeps its row.